The Paycor WISE Assistant plugin for Claude, which brings Paycor's AI-powered assistant into Claude, comes with three skills. Their names are `ask-wise`, `send-excel-data-to-wise` and `upload-to-wise`. The plugin's marketplace listing on claude.com shows all three under the heading "What's included", each with a description of when that skill should be used.